**Q: We haven't upgraded past the Claude 4 family. Did we lose computer use when the newer models came out?**

You didn't. Six Claude 4 generation models are listed as supporting the computer use tool, the feature for screenshot, mouse and keyboard control of a desktop: `claude-opus-4-8`, `claude-opus-4-7`, `claude-opus-4-6`, `claude-opus-4-5-20251101`, `claude-sonnet-4-6` and `claude-haiku-4-5-20251001`.

The tool version that you send depends on the model. Four of the six, Claude Opus 4.7, Claude Opus 4.6, Claude Opus 4.5 and Claude Sonnet 4.6, work only with `computer_20251124`, which requires a beta header, and they can't use the newer `computer_toolset_20260801` toolset. Confirm the accepted version for each model ID before sharing one tool definition across several models.